# How to check a Claude Code plugin that installed but does nothing

A Claude Code plugin can finish installing and still show no effect: you type `/` and its skills are absent, or you ask Claude to use it and nothing happens. Check the plugin's state in this order before you change anything.

**1. Verify that it is installed and enabled.** Inside a Claude Code session, type `/plugin` to open the plugin panel and go to **Installed**. The plugin should be listed there and enabled. The shell gives you the same list without a session:

```shell
claude plugin list
```

Each plugin in that output comes with its version, its scope, and `Status: ✔ enabled`.

**2. Look at the Errors tab.** The same `/plugin` panel has an **Errors** tab. Every entry on it has two parts, an error message and a guidance line.

**3. Reload when the install is recent.** If the plugin is installed, has no errors, and was installed during the session you are in now, type this at the Claude Code prompt:

```text
/reload-plugins
```

The output starts with `Reloaded:` and counts the plugins, skills, agents, hooks, and servers. A failed load adds `N errors during load. Run /plugin for details.`

**4. See what the plugin contains.** For a plugin that someone else published, which loads without error yet shows no skills, return to **Installed** in `/plugin` and open the plugin's details pane. The pane lists the plugin's contents. When no skills are listed there, the plugin has none to offer when you type `/`.